At the end of a semester, a teaching assistant for a statistics course wants to remove an outdated problem set that he uploaded for use with Claude. He has its ID and needs the request that gets rid of it. In the beta Files API of the Claude API, the Delete File operation is a `DELETE` request to `/v1/files/{file_id}`:

```
DELETE /v1/files/{file_id}
```

He replaces `{file_id}` with the ID of the problem set. The path names one file, and it is the same path that Get File Metadata uses. Only the HTTP method tells the two apart: `GET /v1/files/{file_id}` retrieves the file's metadata, while `DELETE` on that path deletes the file. If he had lost the ID, the operation for seeing his files would be List Files, `GET /v1/files`.